**Q: How much damage could someone do with a leftover setup token for a Claude Enterprise MCP tunnel? I figured it stopped working once used.**

Finishing setup doesn't disable it. The token stays live until it is revoked or expires, and during that time anyone holding it can add a certificate authority (CA) to the tunnel or revoke one. A forward proxy that intercepts TLS can read any setup token, which is one way it gets exposed.

Since a running install has no need for the token, revoke it as soon as setup passes. An Owner does this on the tunnel's page, under **Setup tokens**. Afterward, have the Owner check the tunnel's CAs, because revoking the token leaves in place any CA that it added.